Calling `GET /v1/compliance/organizations/{org_uuid}/settings` in Anthropic's Compliance API lets you check five kinds of control against your documented baseline: retention windows, content redaction, single sign-on enforcement, the IP allowlist, and session duration. The endpoint, named Get effective organization settings, returns the values in force for one linked organization under your parent. Whoever runs the check does not need administrator Console access. A Compliance Access Key with the `read:compliance_org_data` scope authorizes the request.